**How sec-default guards the tool pool in Claude Code**

sec-default is a mod, a Claude Code plugin whose behaviour lives in a hooks module. It ships inside Claude Code, with source in `mods/sec-default` of the anthropics/claude-code repository. Plugins run in tiers: those a person installs sit in the `user` tier, beneath the organization's `prepend` tier and above its `append` tier.

The `tool.list` event matters because whatever its hooks answer becomes the session's tool pool, for the model and for every agent. sec-default holds three groups of tools as the organization's tiers listed them: those of managed MCP servers, those of plugins the organization seats itself, and those of MCP servers declared in such plugins' own manifests. A person's plugin can neither remove nor reword one.

Edits made by the organization's own hooks are held too. A tool such a hook added keeps the organization's entry, and a tool it removed stays removed, regardless of what a person's plugin lists or the order in which hooks ran. One limit applies: a plugin seated ahead of sec-default runs outside it, so sec-default holds no tool that plugin adds.

Everything else stays as the user tier left it, including a person's rewording of a built-in tool. That changes when an organization's `prepend`-tier plugin hooks `tool.list`. Its additions cannot be told from what the engine built, so every listed name then keeps the organization's entry.

Managed deny rules shape the pool as well. A `permissions.deny` rule in managed settings that is a whole tool, or that names a server, comes off the answer, along with any hook-added name that reads as it. This holds in every case but `allowModsToOverrideDenyRules`.